About 10% of one company's Claude Code sessions since mid-May contained a classifier denial, meaning the classifier that reviews tool calls blocked an action. Anthropic reported the number on August 7, 2026 and read it as a sign that the check was "doing real work without slowing legitimate tasks." The company was Gusto. Its engineers had been driven by permission fatigue toward skipping permission checks altogether, and ending that fatigue was Gusto's reason for taking up auto mode, where the classifier stands in for approval prompts.